When every provider's driver falls short of what your Claude browser agent needs, the fallback is to write one yourself, for instance with Playwright. This is advanced work within the browser toolset, a beta class in Anthropic's Python and TypeScript SDKs. To see one approach, look at a sample that talks to Chromium over CDP, the Chrome DevTools Protocol, and exists in both languages. It is not production code. You will find it in the `browser-toolset` folder of anthropics/claude-quickstarts.